**Q: Working through the Cookbook's "Hosting your agent" notebook. Where does my API key go, and is the deployed agent on the same model as the original research agent?**

In that Python Claude Agent SDK notebook (May 22, 2026), the key goes in `hosting/.env`, which is gitignored. Create it from the example file, then set `ANTHROPIC_API_KEY` in it:

```bash
test -f hosting/.env || cp hosting/.env.example hosting/.env
```

The model is not the same by default. The hosting layer uses `claude-sonnet-4-6` so that test requests stay cheap, while the original research agent's default is `claude-opus-4-6`. To match the original configuration exactly, add this line to `hosting/.env`:

```
MODEL=claude-opus-4-6
```